# Troubleshooting: a workflow run stays paused after a Managed Agents budget update

**Applies to:** Claude Managed Agents (beta, header `managed-agents-2026-04-01`) sessions that have a budget, meaning a hard cap on spend priced at public list rates, and that have open workflow runs.

**Symptom.** The session went idle with `budget_reached`. You changed or removed the budget and the update succeeded, but one workflow run never emitted `workflow_run.status_running`.

**Cause.** A budget update restarts only what the budget itself paused, and each workflow run in that group gets a `workflow_run.status_running` event. A run that an interrupt paused is outside the group. It remains paused and the update produces no running event for it, even if the interrupt arrived while the session was sitting at its budget.

**Why the event list may show no interrupt.** If your client sent `user.interrupt` while all threads were paused at the cap, the platform accepted it without listing it. It halted no thread, as none was running, but it was still able to pause the open workflow runs. Check your client's own record of what it sent.

**Fix.** Order matters:

1. Change or remove the budget with a session update, if you have not done so yet.
2. Send a `user.message` that asks the agent to continue its runs.

**If the message returns a 400 error.** The session is likely still at or over its budget. In that state it takes only `user.tool_confirmation`, `user.tool_result`, `user.custom_tool_result` and `user.interrupt`, which settle work in progress. A `user.message` would start new work, so it is rejected, and the error names those four events. Complete step 1 before sending the message again.